**Creating and assigning the `memory` directory on macOS**

The command below makes the `memory` directory on a Mac's writable data volume and sets its owner, for use by a Claude Managed Agents self-hosted worker that mounts memory stores (beta):

```bash
sudo mkdir -p /System/Volumes/Data/mnt/memory && sudo chown "$USER" /System/Volumes/Data/mnt/memory
```

The owner has to be the worker's user. `$USER` resolves to whoever types the command, which is correct only if the worker runs under that same account. Otherwise, put the worker's username in place of `"$USER"`.